The message “No Claude Platform organization was found for this account” can appear in Anthropic's Verification Portal after someone clicks **Refresh** on a linked cloud account, meaning an AWS account, Google Cloud project, or Azure subscription. Its remedy has one condition. If the Claude Platform organization was created recently, let a few minutes pass and then click **Refresh** once more.